**Q:** Resuming a saved session in Claude Desktop over SSH gave me "A check on the host didn't finish." Is my session broken, or should I just retry?

**A:** Retry first. That's the initial step for `A check on the host didn't finish.`, whose longer form is `Claude Code wasn't started, because a check on the host didn't finish.` Should the same message come back, the next question is whether the SSH host uses a launcher, which Claude Code on the host gets started through. If it has one, that launcher is the thing to check, so pass the message to whoever manages it.